Which model actually handled that rider's complaint, and why was it turned down? The developer of a bike-share app has been answering such questions by piecing together timestamps from several log files, because declined requests can be retried on another model.

API tracing on Claude Platform puts both answers in one place. A request's span, its record in the trace, includes the refusal category and the model that served the request. The category is the label that a declined Claude API request can carry.

With tracing in use, the developer finds the span for the rider's request and reads the two values there. Recording `stop_details.category` and `model` for every refusal complements this by showing which prompts and models produce refusals.